Analytics chat is a Claude Enterprise feature that lets admins ask about their organization's usage in plain language, without pulling a full report. Anthropic's August 2026 cost guide gives two sample questions an admin could ask: "Who are our top spenders this month?" and "Which team's usage grew fastest this quarter?"